Can any tool in a Claude API request be given example inputs? A tool the developer defines, such as a custom `get_weather`, can. For client tools whose schema comes from Anthropic, support is partial, since only some of them take examples. The field in question is `input_examples`, and the way to check a given kind of tool is to open the Claude tool reference, find the Tool definition properties table, and read the row for that field.